# Forum answer: "Is `Anthropic.APIError` enough in TypeScript?"

> My Node service catches `Anthropic.APIError` from the Claude TypeScript SDK. What am I missing?

You are missing one case, a connection that drops in mid-stream. The other failures are covered: error responses, error events inside a stream, client timeouts, and connection failures before a response arrives.

What a dropped stream throws depends on how you opened it. With `client.messages.stream()`, you get `AnthropicError`. With `stream: true` on the request, you get the runtime's own error, such as `TypeError`. Keep a final branch for it.

The classes below are properties of `Anthropic`, tested from narrow to broad. The helper functions are yours.

```typescript
try {
  await askClaude(input);
} catch (err) {
  if (err instanceof Anthropic.APIConnectionTimeoutError) onTimeout();
  else if (err instanceof Anthropic.APIConnectionError) onNoResponse();
  else if (err instanceof Anthropic.InternalServerError) onServerFault();
  else if (err instanceof Anthropic.APIError) {
    if (err.status === 402) onBilling();
    else onApiError(err);
  } else onOther(err); // dropped streams end up here
}
```

`APIConnectionTimeoutError` means the SDK stopped waiting. `APIConnectionError` includes that timeout along with any other pre-response connection failure, which explains the order. `InternalServerError` handles all 5xx statuses. A 402 has no class, so it is recognized by `status`.

Keep the general `onApiError` branch even after adding handlers for specific error codes. An error code is the optional `error.details.error_code` value, which names one of several causes sharing an `error.type`. Only some errors have one, and new codes can be added to the set listed under `ErrorDetails` in the API reference. A missing or unknown code should be handled by `type` or HTTP status.